**The turn after `stop_reason: "compaction"`**

`stop_reason: "compaction"` appears with compaction at a token threshold, which message threads (beta) accept on the Claude API, Claude Platform on AWS and Claude in Microsoft Foundry. The SDK thread helper's following turn receives a 404 error. It reacts either by replaying the full conversation, compaction block included, in a new create request, or by ceasing to use `thread`. The replay places messages ahead of the block, so the API might not store it. In that case the helper replays on every turn or stops using `thread`.